**The hello example works through my Claude MCP tunnel. What do I change to put my own MCP server behind it?**

Three steps adapt the Docker Compose quickstart stack for MCP tunnels on Claude Platform (research preview). First, add your server to `docker-compose.yaml`, or run it on the same Docker network. Second, give it a route in the proxy config, `config/mcp-proxy.yaml`. A route maps a subdomain to a server address, as the sample's entry shows:

```yaml
routes:
  echo: http://hello-mcp:9000
```

Write an entry of the same shape with your own subdomain, host and port. Third, restart the proxy service:

```bash
docker compose restart mcp-proxy
```